**Priority Tier, Google Cloud endpoints, and token budgets for Claude Sonnet 5.6**

Priority Tier should be left out of capacity plans for Claude Sonnet 5.6 if you hold a commitment and are migrating from Claude Sonnet 4.6, 4.5, 4, or Claude Haiku 4.5. Those four starting models share further steps. Budget for more text and image tokens, and update any code that rescales image coordinates. If you call the model through Claude Models on Google Cloud (Google managed), replace regional endpoints.